An EC2 instance with an IAM role already holds AWS credentials, but those are not what it exchanges for Claude API access. It uses them to ask AWS for a signed statement of its IAM identity, and that statement is what gets exchanged under Workload Identity Federation (WIF). The statement takes the form of an OIDC identity token signed by AWS. The call that produces it, on EC2 as well as on Lambda, ECS, and EKS, is `GetWebIdentityToken` in AWS STS.